**My Claude artifact pulls from my Google Calendar. If I share it, will teammates be using my connection?**

No. On a paid plan, a Claude artifact can read from connected tools like Asana, Google Calendar or Slack and make changes in them, but each person connects their own tools, even on a shared artifact. For live data, the artifact uses the connections of the person who has it open, not yours. There is one thing to watch: if Claude copied any data from your tools into the artifact itself, anyone who can open the artifact can see that data. Look through the artifact for copied information before you share it.